**For Zoom Smart Summary approvals on Windows, I can just call `Approve()` on whichever handler shows up, can't I?**

No. The Smart Summary example in the partner-built Zoom plugin (Anthropic's knowledge-work-plugins repository) for the Zoom Meeting SDK for Windows answers three approval callbacks with three different methods. `Approve()` is used only in `onSmartSummaryStartRequestReceived`, on `IMeetingApproveStartSmartSummaryHandler`. In `onSmartSummaryEnableRequestReceived`, the example calls `ContinueApprove()` on `IMeetingApproveEnableSmartSummaryHandler`. In `onSmartSummaryEnableActionCallback`, it calls `Confirm()` on `IMeetingEnableSmartSummaryActionHandler`. Each handler is null-checked first.

```cpp
void onSmartSummaryEnableRequestReceived(
    IMeetingApproveEnableSmartSummaryHandler* handler) override {
    if (handler) handler->ContinueApprove();
}

void onSmartSummaryStartRequestReceived(
    IMeetingApproveStartSmartSummaryHandler* handler) override {
    if (handler) handler->Approve();
}

void onSmartSummaryEnableActionCallback(
    IMeetingEnableSmartSummaryActionHandler* handler) override {
    if (handler) handler->Confirm();
}
```